A news publisher runs two things on one Claude model through the Claude API: a bulk job that tags archive articles and a live tool for editors. The platform engineer wants to restrain the tagging job but worries that any share assigned to it will sit idle overnight.

A workspace rate limit is a cap on that workspace, and the unused part stays available to the organization's other workspaces. Suppose the organization's limit for the model is 2,000,000 input tokens per minute and the tagging workspace is limited to 1,500,000:

| Tagging workspace uses | Left for other workspaces |
| --- | --- |
| 1,500,000 (its limit) | 500,000 |
| 1,000,000 | 1,000,000 |
| 0 | 2,000,000 |

Tagging can never take the last 500,000, and when it is stopped, the editors' workspace can draw on all 2,000,000. Claude Platform on AWS doesn't offer per-workspace rate limit configuration.